**Making a briefing sound right and easier to review**

When a briefing from Claude Cowork doesn't have the structure or voice the user wants, the fix is to give Claude something to match: an example the user likes, placed in the working folder. When the question is which parts of a draft to check first, the answer is to ask Claude to flag uncertainty by including the words "flag anything you're not confident about" in the prompt.